**Response fields of List Users**

The response of the Claude API's beta List Users endpoint, `GET /v1/organizations/users`, has four top-level fields. `data` is an array of `BetaOrganizationUser` objects, one per member on the page. `first_id` and `last_id` are each a string or null and give the first and last IDs in `data`. `has_more` is a boolean that indicates whether more results exist in the requested page direction.